When a Zoom meeting began, when it finished and how many minutes it lasted are all captured from webhook payloads by the Zoom plugin's meeting dashboard example (`anthropics/knowledge-work-plugins`). The end time and duration come from `payload.object.end_time` and `payload.object.duration`, stored with the status `'ended'` on a `meeting.ended` event. The start time comes from `payload.object.start_time`, stored as `actual_start_time` with the status `'in_progress'` on a `meeting.started` event.

```javascript
// meeting.started
meeting.status = 'in_progress';
meeting.actual_start_time = payload.object.start_time;

// meeting.ended
meeting.status = 'ended';
meeting.end_time = payload.object.end_time;
meeting.actual_duration = payload.object.duration;
```